**Why a token with 45 seconds left is not reused**

Reading logs for a webinar agency's scheduling service, Leo notices that it fetched a new Zoom credential while the old one still had 45 seconds of life. He wonders whether that is a bug.

It is the intended behavior of the TypeScript `TokenBroker` pattern in the Zoom plugin for Claude, shown in the guide "Meeting + Webhooks + OAuth Refresh Orchestration". The broker caches the OAuth access token, and `getToken()` begins with this check:

```ts
const now = Date.now();
if (this.state.accessToken && now < this.state.expiresAt - 60_000) {
  return this.state.accessToken;
}
```

Two conditions must hold for the cached token to be returned: it exists, and the current time is more than 60 seconds (`60_000` ms) before `expiresAt`. A token with 45 seconds left fails the second test. In that case `getToken()` starts a refresh, or joins one that is already running.